**Q: I want to know where each setting on a Claude Tag Slack workspace comes from. I figured I'd only get that information by asking for inherited values. Do I have to?**

You don't. The response of the Claude API's beta Get Slack Workspace endpoint, `GET /v1/organizations/claude_tag/slack_workspaces/{id}`, includes a `sources` field that names the settings level each value comes from, and it does so whether or not you pass `include_inherited=true`. What that parameter changes is the `settings` field: by default it holds what the workspace itself stores, and with `include_inherited=true` it holds what applies after the organization's Slack defaults are taken into account.